`claude auth login` and `claude auth logout` are how a developer leaves an Enterprise Admin Console organization sign-in in Claude Code. Running the first and selecting their own account gives the developer that account back. Running the second signs them out of everything. Developers who use VS Code run both commands in a terminal.

```text
claude auth login
claude auth logout
```